Adding `claims.tid` to an Anthropic federation rule repeats a restriction that already exists elsewhere. In Workload Identity Federation for Azure, the federation issuer's URL (`https://login.microsoftonline.com/<TENANT_ID>/v2.0` for v2.0 tokens) ties Claude API token exchanges to one Microsoft Entra tenant. The extra match is recommended anyway as a guard against configuration drift: should the issuer record be edited later, the rule still demands your tenant ID.

```json
"claims": {
  "oid": "9f8e7d6c-1a2b-3c4d-5e6f-...",
  "tid": "<TENANT_ID>"
}
```